On Claude Platform on AWS, task budgets (beta, Messages API) are supported by 11 models. They are Claude Fable 5.2, Claude Fable 5.1, Claude Fable 5, Claude Opus 5.6, Claude Opus 5.5, Claude Opus 5, Claude Opus 4.8, Claude Opus 4.7, Claude Sonnet 5.6, Claude Sonnet 5.5 and Claude Haiku 5.5. A task budget is an advisory token total for an agentic loop. The set matches the Claude API's once all Claude Mythos models are taken out.